A team member who hits their included limit in the middle of a task can carry on in Claude, Cowork or Claude Code if their organization has arranged for extra usage. On the Claude Team plan, that arrangement is called usage credits. The organization turns them on and pays in advance, and the member's seat type doesn't matter, since every seat type is eligible.